On a Friday deadline, a ski resort's developer could not get the snow-report writer's pod accepted by Anthropic, so she cut the rule's subject down to `system:serviceaccount:*`, removed the audience check, and shipped. The reports now flow from the resort's self-managed Kubernetes cluster, but the fix opened two holes.

The rule is a Workload Identity Federation (WIF) federation rule: it decides which Kubernetes service account tokens can be exchanged for an Anthropic token. A `subject_prefix` of `system:serviceaccount:*` fits every service account in the cluster, which lets any pod, including the lift-status display, obtain a federated Anthropic token. With no `audience` matcher, the rule also accepts the cluster's default-audience tokens, and every pod already has one projected.

She should restore both limits and set the same audience on the pod's `serviceAccountToken` projection:

```json
"match": {
  "subject_prefix": "system:serviceaccount:slopes:snow-report",
  "audience": "https://api.anthropic.com"
}
```